An on-call engineer is trying to work out why a checkout service began failing. The clues are scattered across several systems, and there is more material than one agent can examine well.

Multiagent orchestration in Claude Managed Agents is meant for jobs with too much work for a single agent to do well. A lead agent breaks the job into pieces and delegates each one to a specialist, and every specialist has its own model, prompt, and tools. Anthropic's own example matches the engineer's case: a lead agent runs an investigation while subagents fan out through deploy history, error logs, metrics, and support tickets. Each strand of evidence can go to an agent set up for it while the lead agent runs the overall inquiry. Multiagent orchestration was in public beta as of Anthropic's May 19, 2026 announcement.